**Q: I've got a board meeting tomorrow and just want to double-check one claim. Which Claude product fits that?**

Chat. Anthropic's guide "The Founder's Playbook: Building an AI-Native Startup" lists sanity-checking a claim before a board meeting as one of its examples for Chat, alongside getting the one-sentence takeaway out of a dense investor memo and making sense of a long Slack thread with your team. The guide's rule is to reach for Chat when the task is a question, a rewrite, or a quick brainstorm, and its reason is that Chat is "Fast, conversational, no setup." It positions Chat for the constant small tasks of running a company, while longer research jobs go to Claude Cowork and software work goes to Claude Code.